A trainee has two problems on the same household: a power of attorney that was never signed, and a brokerage account still in one spouse's name although the plan puts it in a trust. He asks whether both go on one list. The estate-and-tax-brief skill in Anthropic's Claude for Financial Advisors plugin keeps them separate in the brief. Per-document insights are internal to a single document, so the unsigned power of attorney is a Step 2 observation, from the step that pulls the estate plan from the estate platform. An account titled against what the plan intends is a Step 5 comparison, from the step that checks accounts against the plan. The skill describes cross-system titling and beneficiary mismatches as its own job, distinct from those per-document insights.